"AI capabilities and limitations" on Claude Academy is the companion course to "AI Fluency: Framework & Foundations". AI Fluency teaches four human competencies, known as the 4D Framework: Delegation, Description, Discernment and Diligence. The companion course covers the other side, the machine properties that those competencies respond to. Learners can take the two in either order, and finishing AI Fluency first is not required.